**Who an in-app survey was opened to**

An organization admin can launch an in-app survey to the whole organization or to a narrower audience, starting right away or at a scheduled time. A narrower audience consists of the members who belonged, at launch, to any selected group, department or cost center. The Claude API's compliance feed, `GET /v1/compliance/activities`, distinguishes the two cases with the boolean `all_members`: true for every member, false for a targeted audience. The launch is logged under the type `claude_survey_created`.